**I assumed the Contract-Factory — Sociétés & SIREN plugin only works one company at a time, starting from the company. Can't I start from a person instead?**

You can start from a person. The Contract-Factory — Sociétés & SIREN plugin on the Claude marketplace can find every company that a given individual manages, so if you know a director's name you can see the set of French companies they run. It also goes below company level: for a chosen French company, it can list that company's establishments along with their SIRET numbers, the identifiers attached to those establishments. Both lookups draw on official data from France's National Business Register (RNE).